Five things happen in a typical streamed Claude request written in Java: a collector is created, the stream is opened in try-with-resources, each event is recorded, text fragments are printed, and the finished message is fetched. That last fetch raises an exception if any part of the stream went unread.

```java
MessageAccumulator accumulator = MessageAccumulator.create();
try (StreamResponse<RawMessageStreamEvent> streamResponse = client.messages().createStreaming(params)) {
    streamResponse.stream()
        .peek(accumulator::accumulate)
        .flatMap(event -> event.contentBlockDelta().stream())
        .flatMap(deltaEvent -> deltaEvent.delta().text().stream())
        .forEach(textDelta -> System.out.print(textDelta.text()));
}
Message message = accumulator.message();
```

The Anthropic Java SDK pieces responsible are `createStreaming`, which takes the `MessageCreateParams` named `params`, and `MessageAccumulator`.